At a genealogy-research startup, two tasks landed on the same afternoon: point a Claude workspace at a different bucket, and upload the team's answer to a case that is still open. The developer figures the upload can happen after the switch.

It has to happen before. The bucket is customer-owned storage under Enterprise Frontier Safeguards (EFS, in beta), and teams that review Safety Cases there respond by creating a file at `<organization ID>/review-responses/<case_id>.json`. If the workspace's bucket is changed or removed first, Anthropic might not read that response file.

Uploading the file is only half of the requirement. The developer responds to every open Safety Case for the workspace, waits until those cases close, and then changes or removes the bucket. The rule covers both moving to another bucket and dropping the bucket altogether.